**One backend endpoint per question**

Substitution rules and pickup eligibility change, and a tool that applies them itself, after querying the catalog for the SKU, inventory per store and fulfillment for cutoffs, is difficult to keep correct. That logic belongs upstream, in a single backend endpoint that answers the question and that an agent tool calls. The case differs from genuine fan-out, such as three independent reads of sales, inventory and campaign status for a merchant's "get today's snapshot" query. Anthropic's "A guide to the anatomy of effective commerce agents" files this advice under "Optimize the tool's own backend."